# How to Migrate a Claude Code Action Workflow from v0.x to v1.0

Version 1.0 of Claude Code Action, the GitHub action `anthropics/claude-code-action`, deprecates two v0.x inputs: `direct_prompt` and `custom_instructions`. These steps convert a workflow that uses them.

**1. Rename `direct_prompt` to `prompt`.** The presence of this input also selects the mode, which the action detects automatically with no manual configuration. With `prompt`, the action runs in automation mode and executes immediately, without waiting for an @claude mention. Without `prompt`, it runs in interactive mode and waits for @claude mentions in comments.

**2. Move `custom_instructions` into `claude_args`.** Use the `--append-system-prompt` flag:

```yaml
# Old (v0.x)
direct_prompt: "Review this PR"
custom_instructions: "Focus on security"

# New (v1.0)
prompt: "Review this PR"
claude_args: |
  --append-system-prompt "Focus on security"
```

**3. Check which system prompt flag you typed.** `--append-system-prompt` adds your text to the default system prompt, which matches how `custom_instructions` behaved in v0. The similarly named `--system-prompt` replaces the default system prompt entirely, so it does not reproduce the old behavior.

**4. Allow individual Bash commands through `claude_args` if the task calls for them.** The `--allowedTools` flag takes a list of commands:

```yaml
claude_args: |
  --allowedTools "Bash(npm:*),Bash(git:*)"  # Allows npm and git commands without asking
```

This setting lets npm and git commands run without asking.